Read the message text before choosing a fix for a Claude API thinking-block failure. Wording about a block being bound to a different conversation points to the prefix check. The phrase "must remain as they were in the original response" points to another problem, the 400 for modified `thinking` or `redacted_thinking` blocks, which can arise when resent blocks differ from what the API returned. That second error might persist after you set `prefix_mismatch_behavior`.